**Can I restrict outbound traffic from the MCP tunnel pods with the Helm chart? Once I flip the switch, is it guaranteed to be enforced?**

You can restrict it, but enforcement depends on your cluster. The Helm chart for the Claude Enterprise MCP tunnel stack limits the tunnel pods' egress, meaning their outbound connections, when you set `networkPolicy.egress.enabled: true` in `values.yaml`:

```yaml
networkPolicy:
  egress:
    enabled: true
```

The policy has an effect only where the cluster's network plugin enforces NetworkPolicy. On a plugin that doesn't, the value is set but the pods' egress isn't limited, so confirm what your plugin does. On a running install, apply the change after the edit.